**Q: My understanding is that modernize-assess in the code-modernization plugin commits to a single strategy from a fixed list and doesn't leave me with a menu. Correct?**

Correct. The last part of `ASSESSMENT.md`, the file the command writes for a system, is headed Recommended Modernization Pattern, and Claude is told to name one of six patterns: Rehost, Replatform, Refactor, Rearchitect, Rebuild or Replace. The choice comes with a one-paragraph rationale and the plugin command that the recommendation routes to, which is `uplift`, `transform` or `reimagine` depending on the kind of move. For Rehost and Replace, which change no code, the assessment says that no build command applies and explains what the analysis is still good for.